A newly created, unredacted memory can be recognized from four values in its version record on Amazon Bedrock. The kind of change reads `"created"`, the location reads like a file path such as `/preferences/formatting.md`, and neither a redaction time nor a redacting caller is present. A redacted version would instead show a `null` path. In the sample 200 response of the Claude API's beta List Memory Versions endpoint, these values are `operation: "created"`, `path: "/preferences/formatting.md"`, `redacted_at: null` and `redacted_by: null`.